An LLM gateway or proxy between Claude Code and the API is a usual cause of auto mode's "this session isn't eligible" notice, which means the server's checks on actions aren't reaching the session. The trouble comes from a gateway that strips or rewrites request headers, drops request fields it doesn't recognize, or edits responses. The server then never gets the request for checks, or Claude Code never gets the results. If your configuration or the responses identify the gateway, the notice names it.